Three sections of the report share a minimum of 800 words and a target of 1,200: Investment Thesis, Company Description and Valuation Methodology. Financial Analysis is longer, at 1,200 minimum and 1,800 target, and Management Bios needs 1,000 and aims for 1,400. Products & Services runs from 700 to a target of 1,000, Risk Factors from 600 to 900, and the page 1 Investment Summary from 500 to 700. All eight are the non-critical entries in the word-count table for Task 5 (Report Assembly) of the initiating-coverage skill in anthropics/financial-services.